**Review comments on a team runbook for Claude Code Remote Control**

The draft covers a machine that runs `claude remote-control`, the server that lets claude.ai/code and the Claude mobile app reach local Claude Code sessions.

```text
1. "working folder not found": reinstall Claude Code.
2. "The program file this Remote Control started from is gone": ignore it.
3. "Remote credentials fetch failed": try again later.
```

**Line 1.** A reinstall targets the wrong thing. `Session failed: working folder not found:` quotes a path, and the session couldn't start because no folder is there. With the server still up, either restore that folder and start the session again or stop the server. If it has already exited, rerun `claude remote-control` from an existing folder.

**Line 2.** Ignoring the warning misses an exception. It means the server's program file is missing and new sessions use the newer version that replaced it. New sessions start without a restart, except when Claude Code is installed on network storage. That case calls for an immediate restart of the server and for following the network-storage install instructions. Please add that stopping the server and running `claude remote-control` again moves the server itself to the newer version.

**Line 3.** Waiting collects no evidence. Claude Code failed to obtain a short-lived credential from the Anthropic API. Capture the full error from the shell, then search the log for `code-session`:

```bash
claude --remote-control --debug-file claude-debug.log
```

List the common causes as well. A firewall or proxy may block the outbound HTTPS request, and Remote Control requires the Anthropic API on port 443. An accompanying `Session creation failed — see debug log` points to an earlier setup failure that the same search finds.